To keep show notes consistent, a podcast-hosting tool on Claude Sonnet 4.5 writes the first words of the model's reply itself. Its Messages API client also sends several old beta headers and an `output_format` parameter.

Starting the assistant's turn for it is a prefill, which returns an error on Claude Sonnet 5.6. Code from Claude Sonnet 4.5, Sonnet 4 or Claude Haiku 4.5 replaces prefills, checks how it parses tool input, and removes beta headers the model doesn't need:

* Remove `context-1m-2025-08-07` and `interleaved-thinking-2025-05-14`.
* Replace `fine-grained-tool-streaming-2025-05-14` with `eager_input_streaming: true` on each user-defined tool that needs it.
* From Claude Sonnet 4, also remove `output-128k-2025-02-19` and `token-efficient-tools-2025-02-19`.

Replacing `output_format` is an additional step for code from Claude Sonnet 4.5 or Claude Haiku 4.5, so the podcast tool needs it too.